**Q: If I paste in a citation myself, I assume it stays marked as mine rather than getting one of the model tiers. Is that how reg-gap-analysis handles it?**

Yes. In the reg-gap-analysis skill of the privacy-legal plugin, in Anthropic's claude-for-legal repository, user-supplied citations remain tagged `[user provided]`. The three tiers, `[settled]`, `[verify]` and `[verify-pinpoint]`, are for model-knowledge citations.

Other origins keep their own labels as well. A citation retrieved by a research tool keeps its source tag, which is `[Westlaw]`, `[issuing authority site]` or the name of the MCP tool. A citation that came from a web search remains `[web search — verify]`. The skill says never to strip or collapse these tags.